**Porting a plugin reader to connectors**

Code that already reads Claude Enterprise plugins with a Compliance Access Key can keep its organization logic when it moves on to the Admin API's Connectors API, because `organization_id` behaves the same in both. One addition is required. The Connectors API is in beta (and closed to organizations with HIPAA readiness enabled), and its endpoints respond with 404 Not Found to any request lacking this header:

```text
anthropic-beta: ce-connectors-2026-09-16
```